An adjunct who supervises a consumer protection clinic sits down to complete the Illinois deadline table in the Claude for Law School Clinics plugin and is unsure how much to include. The file, `legal-clinic/references/plausibility-bands/IL.md`, gives its own instructions. It should hold one row for each deadline type that the clinic sees regularly, laid out in three columns:

```
| Deadline type | Typical range from triggering event | Notes |
```

The range is counted from the triggering event, such as service or final judgment. It is "a plausibility window, not a holding": it marks what looks reasonable and does not decide what the law requires. The Notes column is where he cites the governing rule, so that a student has somewhere to recompute the deadline against.